Turn count drives the cost of an agentic task on the Claude API in a nonlinear way: cost grows with roughly the square of the number of turns. The reason is that each turn resends the entire conversation, including the system prompt, tool definitions and all earlier turns. An added turn is one more request, and that request is longer than any before it. By this approximation, a task with twice as many turns costs about four times as much.